The `rfq-to-quote` skill in the Claude for Manufacturing plugin has two alternatives for a customer's STEP file when the import into Fusion fails or when Fusion is not connected. It can read the STEP file as text without CAD, with the result labelled unverified, or it can take a hand-entered feature list. The plugin's CAD adapter reference points to `rfq-to-quote/reference/design-step.md` for these cases.